**Q: I've been using Claude Code on our huge monorepo all day and my laptop is struggling. Fans roaring, memory climbing. Is that normal, and what can I do about it?**

It can happen. Claude Code is designed to work with most development environments, but it may consume significant CPU or memory when it processes a large codebase. Three habits help:

1. Run `/compact` regularly. It summarizes the conversation to reduce the context size.
2. Close Claude Code and restart it between major tasks instead of keeping it open all day.
3. Consider listing large build directories in your `.gitignore` file.

To rule out your own configuration, restart with `claude --safe-mode`, which shows whether a plugin, MCP server, or hook is causing the load.